**I assumed a team of cheaper models would always beat one big Claude model on cost. Is that wrong?**

The measurements say it is. Across every measured comparison in cost-reduction searches for Claude apps, a single strong model set to the right effort level beat every multi-model team shape on the cost-score plane, which plots what a configuration costs against the eval score it earns. No team arrangement in those comparisons came out ahead. Put your search time into finding the right model and effort setting first. Because these results come from representative benchmark evals, treat them as the expected shape of the outcome and re-measure on your own eval.